Grace is writing the internal FAQ for her company's Claude rollout. One column of her table records which data retention options each product supports, and she is tempted to fill in the row for Claude's browser extension by guessing.

The entry she needs is short. Zero data retention (ZDR) is not supported for Claude in Chrome, the browser extension that allows Claude to read, click, and navigate websites on a user's behalf. The same is true of Claude Cowork, so both rows in her table should read "ZDR not supported."

The two products match on this point even though they are managed separately: Claude in Chrome has its own permission and doesn't inherit a user's Cowork access. On Team and Enterprise plans, an Owner or Primary Owner decides whether the extension is available through the **Enable for your team** toggle in Organization settings > Claude in Chrome.